How many real requests would the new rules refuse? An engineer at an airline's maintenance division can't answer from synthetic test prompts and fears that blocking mechanics' questions to Claude on day one would stall work.

Shadow mode in Inference hooks, a Claude Enterprise feature, fits this. Live traffic goes to the organization's AI security server, which receives whatever the organization chose to check and returns allow or deny verdicts exactly as it would when enforcing. A deny blocks nothing: the request proceeds to the model, even when the server denies it or can't be reached. The engineer can log the verdicts, count the denies against real usage, and tune the policy before enforcing. It is enabled by setting **Mode** to **Shadow mode** and turning on **Enforce verdicts**. With the beta **Check files** switch on, a few files can still be refused.